Homeowners describe a broken appliance, and a Claude-powered troubleshooting agent makes several model calls before finishing its repair steps. The developer tuning it for speed has an eval whose result rows each carry a `latency_s` field, and is unsure which number belongs there when one task involves many calls.

The answer depends on which wait was chosen as the metric for the latency work. Each row's `latency_s` holds that task's value on that wait. If the metric is time to finish, record the seconds for the whole task, across all of its calls. If the metric is a first-token one, record the first call's value.

So a team that cares about when the complete repair steps arrive logs whole-task seconds, while a team that cares about how soon text begins appearing logs the first call's figure. The wait is settled first, and the rows follow it.